Up to three imports appear in the client setup of a Go program for Claude Managed Agents. `context` supplies the context passed to calls, `github.com/anthropics/anthropic-sdk-go/v2` supplies the `anthropic` client and types, and `github.com/anthropics/anthropic-sdk-go/v2/option` joins them when client options are set. A program without options gets by with two:

```go
import (
    "context"

    "github.com/anthropics/anthropic-sdk-go/v2"
)
```

Both SDK packages arrive in the project through one command, `go get github.com/anthropics/anthropic-sdk-go/v2`.